"Dreaming with a dynamic workflow" is a Claude Cookbook recipe that shows how to build a custom dream. In Claude Managed Agents, a dream (research preview on the Claude API) reviews past sessions to curate an agent's memory store. The recipe's version gives more control: the developer chooses the prompts and models, and decides when the dream runs, which transcripts it reads, and what it does with them.